Custom tools for a Claude Managed Agents client may execute more than once for the same call, so they need to be safe to repeat. The cause is crash recovery. If the client process dies while a tool is in progress, the restarted client runs that tool again. This is how the TypeScript reference custom tool loop, the recommended base for clients with real users and approvals or calls over 325 seconds, behaves.